Airtree's company research Skill is a Claude Cowork workflow that supports the venture firm's founder meetings. Airtree meets thousands of companies every year, and Partner Jackie Vullinghs said the Skill means investors can go deep from the very first conversation rather than spending it on introductions. Vullinghs also said that using Cowork hasn't changed what Airtree does, but it has changed what the firm can do with the time given back.